Code not yet written appears in an html-plan page as pasted text whose `title` includes the word "sketch", with `lang` choosing the highlighting and an attribute such as `start="38"` fixing the first line number. Existing code is cited instead: `src` with a range like `lines="a-b"`, or `lines="40"` for a single line. Packing the page reads that file under `--root`, stamping the commit when it is a git checkout, or from git when `ref="<sha|branch>"` is given. Both forms use `doc-code`, a block of html-plan in Anthropic's claude-plugins-community repository.

```html
<doc-code title="limits.ts · sketch" lang="ts">
<script type="text/plain">
export async function assertUnderLimit(userId: string) {
  if (await store.countScheduled(userId) >= 50) throw new LimitError(50)
}
</script>
</doc-code>
```